The Rust SDK for the Claude API does not include a tool runner. The tool runner is the beta helper, found in the Python, TypeScript, C#, Go, Java, PHP and Ruby SDKs, that executes tools when Claude calls them and manages conversation state. Rust applications use the manual tool-use loop, in which their own code handles tool calls, tool results and the conversation.